**Where community plugins for Claude Cowork and Claude Code were collected on GitHub**

Community-contributed plugins for Claude Code and Claude Cowork are gathered in a GitHub repository that is now marked as deprecated. Archiving is planned for it, followed by deletion, and its README sends readers to claude.ai/plugins instead. That repository is anthropics/claude-plugins-community, whose README carries the title "Claude Plugins — Community".